**Review comments on a latency proposal for a Claude API support tool**

The proposal under review covers an application with two paths that call the Claude API: a chat window where support staff read replies as they arrive, and an overnight job that summarizes closed tickets. It adds always-on timing code to the request handler of an application that has no logging, turns on streaming for both paths, reports one average latency, and claims that caching the system prompt "saves about two seconds". No runs were timed.

**On the timing code.** Please move it. Instrumentation added for profiling belongs in the eval's runner, the harness that executes the quality test tasks. Because this application has no logging of its own, placing it behind a flag is the alternative.

**On streaming.** Streaming delivers the response progressively while it is generated. It suits the chat window because a person is watching, but the description should say that it cuts the wait people feel more than it cuts total time. Nobody watches the overnight job, so streaming should be dropped from that path's latency changes.

**On the single average.** Chat and the overnight job are different kinds of traffic. One figure covering both misleads about each, so please profile them apart, rank the changes for each apart, and report two sets of results.

**On "about two seconds".** Nothing was timed, so this is an estimate written in the form of a measurement. Seconds should appear only once timing has produced them. Until then, label the caching change as largest, medium or small relative to the other candidates.